Vending machines across a city report faults to a Go service, and its engineer wants Claude on Amazon Bedrock to write a readable ticket for each fault. At startup she'd also like the service to print which models Bedrock offers.

Those goals map to two different modules. Calling Claude relies on the Bedrock package of Anthropic's Go SDK:

```bash
go get github.com/anthropics/anthropic-sdk-go/bedrock
```

Anthropic's example that lists available models depends on AWS's Bedrock client as well:

```bash
go get github.com/aws/aws-sdk-go-v2/service/bedrock
```

One caution applies if the tickets are written by a Claude model numbered 4.6 or lower. Those models don't support API version `2026-10-21` on Bedrock, the latest Anthropic SDK sends it by default, and such requests can return a 400 error. She should pin the SDK version where it is installed so a later install doesn't upgrade it.